The noise floor of an eval is the half-width of the paired-difference 95% confidence interval on the target metric at the current n × R. Here n is the number of cases and R is the number of reps, meaning repeated runs of each case. When evaluating a Claude API prompt or configuration, compute this figure from the baseline run, using the rep count that the baseline actually had.